An intern tidying up after a cancelled horoscope-newsletter writer has confirmed with the team that its customers were told, and now needs the exact clicks to remove its registration from the Claude Console.

The registration is a Linked billing app, part of the Claude Platform OAuth beta, and managing it takes the Admin role. Deleting unlinks every customer and can't be undone, and Anthropic sends customers no email. The steps are:

1. Open the app's **Settings** tab and save or discard any unsaved changes.
2. Under **Danger zone**, click **Delete app**, then confirm with **Delete app**.

The app's row menu on the OAuth apps page (https://platform.claude.com/customers/oauth-apps) also has **Delete**. Afterward, the client ID stops working, every OAuth token is revoked, and requests that bill a customer are refused.